Before briefing a writer, a content lead at an accounting software firm has to settle one thing about a search phrase: do the people typing it want an explanation, or are they ready to pick a product? The phrase might even attract both kinds of searcher.

The skill for this question is `keyword-intent`, included in the Keyword Research Skills plugin made by Automations.app for the Claude marketplace. Its description says it classifies keyword intent, the purpose behind a search, using SERP (search engine results page) evidence, mixed-intent flags and page-format recommendations. Mixed-intent flags bear on his doubt that the phrase has one purpose, and page-format recommendations bear on what kind of page to commission. Timing is part of the guidance: the listing says to use the skill before choosing a landing page or briefing content.